**Do Claude Managed Agents transcripts vanish once a session ends? I figured they were throwaway.**

They don't vanish. A Managed Agents session is a stateful resource, and its transcript persists until you delete it, so removing old transcripts is an action you have to take yourself.

Managed Agents is also not eligible for Zero Data Retention (ZDR). There is one exception: self-hosted Managed Agents under Legacy ZDR. Self-hosting by itself isn't the condition, because the exception names Legacy ZDR specifically.

The feature is in beta and uses the beta header `managed-agents-2026-04-01`. If you self-host, deleting a transcript is only part of the picture: session content that has reached your worker is outside Anthropic's data lifecycle controls, and you handle its retention.